**Worked example: a small release under the generate-changelog command**

Suppose that a maintainer of the anthropics/claude-agent-sdk-python repository is preparing a release. In this hypothetical case, the work since the last release consists of a few bug fixes and some documentation updates, with no new features, no breaking changes and no internal changes. The repository's `generate-changelog` command is a file of instructions that tells Claude how to write the changelog entry.

*What does Claude draw on?* The command directs it to review the recent commits and merged pull requests since the last release, so earlier work falls outside the new entry.

*Which headings appear?* The command names sections like Breaking Changes (if any), New Features, Bug Fixes, Documentation and Internal/Other changes, following the existing format in CHANGELOG.md. It also says to include only the sections relevant to the actual changes. For this release, the entry would have Bug Fixes and Documentation and omit the other three. Each description should be clear and focused on the user.

*Where does the entry go?* It is added as a new section at the top of CHANGELOG.md, immediately after the '# Changelog' heading.

*Which tools does the command allow?* The frontmatter, the settings block at the head of the command file, limits them with one line:

```
allowed-tools: Edit, Bash(git add:*), Bash(git commit:*)
```

Under that line, file edits are permitted, along with the shell commands `git add` and `git commit`.